**Pausing and archiving a deployment**

Pause and archive are the two controls that stop the schedule of a Claude Managed Agents (beta) deployment, which starts sessions at scheduled times. Pausing blocks new scheduled runs while still allowing manual ones. Archiving ends the schedule permanently. Neither affects sessions that are already running, so send those a `user.interrupt` event. On Claude Models on Google Cloud (Anthropic managed), revoking Google Cloud access is no substitute for either control, because it does not stop a scheduled deployment.